**Choosing between `latency-optimize` and `cost-optimize` in the Claude API skill**

The Claude API skill offers two sibling optimization workflows, and the right starting point depends on what is hurting the application.

*Users are waiting too long.* Run `/claude-api latency-optimize`. This subcommand aims to cut the time per completed task, meaning the wait that the application's users actually feel.

*The bill is too high.* Use `cost-optimize`, the sibling workflow for reducing spend.

*Both matter.* Results should then be compared in seconds and in dollars, with both columns carried in every results table. A change that shortens the wait by spending more is visible as a trade only when the two figures sit side by side.

*The work turns out to belong elsewhere.* A latency investigation can hand over to one of four related workflows in the same skill: `build-eval`, `prompt-audit`, `hillclimb` or `preserved-thinking-migration`. Agreeing to such a handover only starts the other workflow. Its own sign-offs and billed runs still need separate approval.

*Only one kind of request needs timing.* The latency workflow ships with a script named `latency_probe.py`. It times a single request shape without running the application, so it suits a narrow question about one call. It does not stand in for timing an agent's whole task, which covers every call in the loop plus everything between the calls, such as tool execution.

Whichever route a latency project takes, a change counts as a win only after the project's eval shows that quality held and a measurement on that workload shows that the wait fell.